**Why a session sees git config instead of the CA variable**

On a Claude Code self-hosted runner with Anthropic-managed git (v2.1.283 or later; public beta, Team and Enterprise plans), an operator's private CA file shows up inside a session as git configuration. `http.sslCAInfo` names the file, while `http.<url>.sslCAInfo` entries send checks of Anthropic-managed git to a certificate file the runner writes for each session. Because a `command` hook begins with the session's environment, it sees this configuration too. Lifecycle hooks for `checkout` and `post-session` differ: they receive the original environment variable as it was set. The variable behind all of this is `GIT_SSL_CAINFO`.